Reading a version number is enough to tell which Rust client a project uses for the Claude API. A dependency on `anthropic` at 0.0.x is the community crate, which does not share the official interface. A dependency at 0.1.0 or later is Anthropic's official Rust SDK, since 0.1.0 is where that SDK begins. Having the official crate does not freeze its interface, though: it is a beta, and moving from 0.1 to 0.2 can alter types or methods your program relies on.